**Testing with one customer before risking the rest**

One customer lost to a timeout, a dropped network connection or a `5xx` may be a sign of a fault at `auth.claude.com`, and further refreshes could cost you more connections. A Linked billing app in the Claude Platform OAuth beta limits the damage by holding everyone else's refreshes and trying just one customer. Only new tokens from that trial justify resuming. Should the trial customer get `invalid_grant`, pick another for the test. Every other outcome leaves the pause in force.